**Seeing when an organization's analytics API capability was switched**

Enabling and disabling an organization's `analytics_api` capability produce the same activity type in the Claude API compliance feed (`GET /v1/compliance/activities`), so the direction of the change comes from two boolean fields. A `previous_value` of `true` with a `current_value` of `false` shows that the capability was enabled just before the change and is disabled just after it. Either field can be missing or null. The activity carrying them is `org_analytics_api_capability_updated`, represented in the response as an `OrgAnalyticsAPICapabilityUpdated` object.